**Catching up after a week away**

After a week of leave, Tomás, an operations manager at a theater, needs to know what was decided about the spring schedule and which tasks are still open. Part of the discussion happened over email and part happened in meetings, so neither place holds the whole story.

The Fyxer plugin for Claude suits this problem because it lets a user ask questions across both the inbox and meeting notes. According to its Claude marketplace listing, those questions can surface action items, decisions and key discussions. Tomás could ask, "What was decided about the spring schedule, and what action items came up?"

When he wants more detail on one meeting, Fyxer also lets him pull up meeting summaries and transcripts. The plugin's tools include `search_meetings`, `get_meeting` and `get_transcript`.